Model Context Protocol (MCP) servers are how agents in self-hosted Claude Managed Agents get tools for working in other systems. An issue tracker is a typical example: once its MCP server is connected, the agent can act on that system through the tools the server exposes. MCP servers fit two situations. One is when agents should read or update data in a service that your team uses. The other is when you have internal tools that can be reached only from your own network.